# A pairing session: an SDK worker that might inherit an API key

Two developers are finishing a worker that calls Claude for one customer under Linked billing, a feature of Claude Platform OAuth. Claude Platform OAuth is a Beta Service, and its behavior can change. The worker uses that customer's OAuth access token, which can bill only that customer.

**Priya:** I export the customer's token as `ANTHROPIC_AUTH_TOKEN` and let the Anthropic SDK client find it.

**Tomás:** The base image might also set `ANTHROPIC_API_KEY`. An SDK client that gets the token from `ANTHROPIC_AUTH_TOKEN` would then send the key and leave the token out. The `ant` CLI makes the same substitution.

**Priya:** What avoids that?

**Tomás:** Hand the token to the client as its authentication token when you construct it. A client built that way sends the token and nothing else. Clients outside those two groups can put both credentials on a request. Once the key is sent, the request is no longer confined to this customer.

**Priya:** We should unset the key, but I can't promise that every host will. Suppose I add `anthropic-user-profile-id` to name the customer's user profile?

**Tomás:** That header is one of three parts. If the key goes out with only that header, Anthropic bills us, exactly as if we had added nothing. Every request also needs `billing_policy` with `bill_to: "user_profile"`, plus the beta header `user-profiles-billing-2026-10-01`.

**Priya:** And with all three in place?

**Tomás:** A request that leaves with the key has two possible endings. It fails, or its cost goes to the customer whom the header names.

**Priya:** Then I'll pass the token at construction and add the three parts as a guard.